A data engineer plans an agent that will run scripts for several analysts at once. Before starting, she wants to know whose account those scripts run in, and whether two analysts' sessions would share one container.

In Claude Managed Agents for Amazon Bedrock, which Anthropic announced in public preview, agent tools run in AgentCore Runtime sandboxes. A sandbox is an isolated environment for running code. These sandboxes are in the customer's own AWS account, and there is one container per session.

So the tools run in her company's AWS account, and each session has a container of its own. AWS operates the service itself. Anthropic explains the arrangement by saying that the service inherits the same AWS primitives that teams build on today, which lets them add agents to existing workflows.